**Q: With Brave image search on, I assume the pictures get uploaded to our inference provider. Right? And which hosts does the app contact?**

The images themselves don't reach the provider. With Brave image search in Claude Desktop on third-party (3P), available in version 20.10192.0 or later, the inference provider sees the search terms and the image titles, because those are part of the conversation.

The app contacts two Brave hosts. It sends the search terms to `api.search.brave.com` along with your Brave key. It then loads small copies of the images from `imgs.search.brave.com`, and those requests don't include the key. Both hosts need to be reachable through your perimeter firewall and proxy.